**Running a hook just before Claude Code compacts a conversation**

Compaction in Claude Code can start because someone typed `/compact`, because the conversation reached the auto-compact window, or through idle compaction. To act right before any of these, use the `PreCompact` hook event. Match on `manual` to catch the typed command, and on `auto` to catch the other two triggers. Don't rely on `continue` or `systemMessage` in this hook's JSON output, because Claude Code drops both.